A multi-turn chat can stay on the backup model instead of going back to the Claude model that refused it. Doing so requires a state object, one for each conversation, passed with every request so that the model that took over is remembered. A server handling two chats therefore creates two of them.

```python
from anthropic import Anthropic, BetaFallbackState, BetaRefusalFallbackMiddleware

client = Anthropic(
    middleware=[BetaRefusalFallbackMiddleware([{"model": "claude-opus-4-8"}])],
)
state = BetaFallbackState()

with state:
    response = client.beta.messages.create(
        model="claude-opus-5-5",
        max_tokens=1024,
        messages=[{"role": "user", "content": "What is a race condition?"}],
    )
```

In the Python SDK's beta client-side fallback feature, that object is `BetaFallbackState`.